Actual or potential competitors who gather in one room or on one call might disclose or discuss information improperly, or act anti-competitively in some other way. To avoid that risk, the Model Context Protocol project imposes conduct rules on any meeting, conference call or other forum related to or sponsored by the project. The MCP Antitrust Policy names these gatherings collectively "Project Meetings".